**Case dependencies belong in the plugin**

An eval case that relies on a skill, agent, hook, or MCP server from your own Claude Code setup won't find it at run time. Such pieces have to be part of the plugin being tested, and a `scaffold_script` can't provide them, as its output is limited to files and git state. Runs started by `claude plugin eval` (v2.1.269 and later) leave out everything personal: user settings file, memory, skills, hooks, MCP servers, `CLAUDE.md` files, and other installed plugins.